**The iOS Swift PKCE example in the Zoom plugin**

The iOS Swift example in the Zoom plugin's PKCE (Proof Key for Code Exchange) guide, in Anthropic's knowledge-work-plugins repository, builds the secret verifier from 32 random bytes filled by `SecRandomCopyBytes(kSecRandomDefault, ...)`. It computes the challenge with CryptoKit's `SHA256.hash(data:)` over the verifier's UTF-8 data. The verifier is then stored in the Keychain under the key `"pkce_verifier"`.

```swift
import CryptoKit

var buffer = [UInt8](repeating: 0, count: 32)
_ = SecRandomCopyBytes(kSecRandomDefault, buffer.count, &buffer)

let data = verifier.data(using: .utf8)!
let hash = SHA256.hash(data: data)

KeychainWrapper.standard.set(verifier, forKey: "pkce_verifier")
```